Sticking with the older model feels thrifty to the moderator-turned-developer of a birdwatching forum, whose spam filter sends every new post to Claude Haiku 4.5. She assumes a newer model must carry a higher price.

For the Haiku line the reverse holds. The legacy Claude Haiku 4.5 costs $1 per million tokens (MTok) of input and $5 / MTok of output. Claude Haiku 5.5, the current Haiku model, is priced from $0.10 / MTok for input and $0.50 / MTok for output.

At those rates, 50 million input tokens cost $50 on Claude Haiku 4.5 and from $5 on Claude Haiku 5.5. The Claude Haiku 5.5 figures are "from" prices, so she should check the full price list before fixing a budget. All four numbers are base prices, before batch discounts or prompt caching rates.